Creating a new workspace with the new key, then moving traffic over, is how you switch encryption keys on Claude Platform. The existing workspace can't detach its key or swap it for another one, because the attachment of a customer-managed key (CMEK) is permanent. That key is one you keep in AWS KMS, Google Cloud KMS, or Azure Key Vault, and access comes from Enterprise Data Controls or from Enterprise Frontier Safeguards, which is in beta.